**Using C# LSP after installation**

C# LSP takes effect automatically once two things are installed: the plugin and the csharp-ls language server. From then on, Claude Code provides enhanced C# support, according to the plugin's marketplace listing. The user opens a C# project and starts coding, and intelligent completions, inline diagnostics and quick-fix suggestions appear during the work. .NET SDK 6.0 or later is required.